**Adding a marketplace and installing a plugin in one command**

Installing a Claude Code plugin from a marketplace that hasn't been added yet became a single step on October 6, 2026, with version 2.1.292. The install command registers the marketplace first when that is needed, then takes the plugin from it. The shortcut does not avoid policy: the checks that `claude plugin marketplace add` applies still run. The option that does this on `claude plugin install` is:

```
--marketplace <source>
```